**When a pause reaches conversations that are already open**

A recruiter has five conversations open and one task still working when she pauses Claude's note-keeping. She wonders whether she has to close them all.

Her Claude Desktop version decides that. On third-party (3P), she pauses memory, Claude's notes on her preferences and corrections, by turning off **Use memory in sessions** in **Settings > Your Claude**.

From Claude Desktop 19.9903.0, the pause counts from the next message in every task and Chat conversation on the device. With 20.24353.0 or later, it also counts in a turn that is under way, apart from a command or an upload that Claude had already begun.

Before 19.9903.0, sessions she started while memory was on can still read and save notes after the pause.